**Q: The browser sends session ids to the server in the assistant-ui Managed Agents quickstart. What stops someone from guessing an id and reading another session?**

A gate function, `ownedSession()` in `lib/owned-session.ts`. The id arrives from the browser and becomes an API path parameter, while the server key can see the whole workspace. So in Anthropic's assistant-ui quickstart for Claude Managed Agents, every route under `/api/sessions/[id]` first passes the id through that function. The id must parse, resolve, belong to this quickstart's agent, carry the quickstart's metadata tag, and not be archived. Files are tied to sessions as well: uploads post to `/api/sessions/[id]/files`, and a download checks the file id against that session's own file set before any byte moves.